# Annotated configuration: reading a Claude Code model policy line by line

```json
{
  "model": "claude-sonnet-5",
  "availableModels": ["claude-sonnet-5", "haiku"],
  "enforceAvailableModels": true,
  "env": {
    "ANTHROPIC_DEFAULT_SONNET_MODEL": "claude-sonnet-5"
  }
}
```

Delivered as Claude Code managed settings, this policy opens sessions on Sonnet 5, offers Sonnet 5.x and Haiku in the `/model` picker, and keeps the Default option on an allowlisted model.

**`model`** is the initial selection for a new session.

**`availableModels`** restricts the named models users can switch to. Adding `"sonnet"` to this list would not open up all Sonnet models, because an entry for a specific model, either a version prefix or a full model ID, disables its family's wildcard. For the same reason, `["sonnet", "claude-sonnet-4-5"]` offers only the IDs that `claude-sonnet-4-5` matches.

**`enforceAvailableModels`** carries the allowlist over to Default.

**`env`** sets `ANTHROPIC_DEFAULT_SONNET_MODEL`, which determines what the `sonnet` alias resolves to. Its counterparts are `ANTHROPIC_DEFAULT_OPUS_MODEL`, `ANTHROPIC_DEFAULT_HAIKU_MODEL` and `ANTHROPIC_DEFAULT_FABLE_MODEL`, for the `opus`, `haiku` and `fable` aliases. These variables also control the version that the account-type default uses.

Without `enforceAvailableModels` or the `env` block, selecting Default gives the user the runtime default and not the version pinned in `model`.

**Not used here:** `deniedModels` and `availableModelsMatch` complete the set of controls. They block specific versions that an allowlist entry would otherwise permit, and they require managed settings and Claude Code v2.1.283 or later.